Replies that start later are the reason one category of application should be tested before it migrates. A chat or support product that ran with thinking off may see that delay on Claude Sonnet 5.6, where thinking can't be turned off and takes time. No test-first caution is attached to classifiers, or to coding, agent and document workloads; for Messages API code of those kinds that ran without thinking, the guidance is simply to move to Claude Sonnet 5.6.